A terminal growth rate of 3.5-5.0% counts as aggressive in a discounted cash flow valuation and is acceptable only for market leaders. Below it sit a moderate range of 2.5-3.5% and a conservative range of 2.0-2.5%, the latter matching the GDP growth rate. Whichever range is chosen, the figure is not to go above long-term GDP growth or the risk-free rate. These ranges and that limit are the instructions Claude gets from DCF Model Builder, the `dcf-model` skill in anthropics/financial-services.